**Three teams, three tools, one definition of done**

After a merger, a logistics software vendor has one team deploying with Helm, one with Argo CD and one with `kubectl apply`. Each runs a Claude Enterprise MCP tunnel on Kubernetes, and each has invented its own way of deciding that an update worked.

They can share one check, because all three methods end with the same two commands:

```bash
kubectl -n mcp-tunnel rollout status deployment/mcp-tunnel
kubectl -n mcp-tunnel get pods -l app.kubernetes.io/component=gateway
```

The first follows the rollout, and the second lists the pods. The change is complete when no old pod is left and each new pod is Ready, which for a tunnel means connected to Anthropic. A team whose install has another install name puts that name in place of `mcp-tunnel`. If new pods don't become Ready, the stall needs correcting immediately.